**Can't find the toggle for web fetch or Claude Code Review since we went to unified HIPAA. Where did it move?**

There's no toggle to find. Under the unified HIPAA configuration on Claude Enterprise, no setting turns these on:

- Web fetch, including in cloud sessions
- Cowork in the cloud, and Dispatch
- Claude Tag, Claude Code Review, and Claude Security
- Self-hosted environments and MCP tunnels
- Computer use, the built-in browser, and "Skip all approvals" mode
- The new version of projects (beta), though classic projects in chat stay covered
- The plugin directory, Channels, and Claude Code usage analytics
- Sharing artifacts outside your organization, session export, and feedback